**A leaderboard of callers by call volume (Python)**

Frequent callers aren't necessarily the largest token consumers, and the default usage ranking is by `total_tokens`. A leaderboard of people, service accounts, and keys by number of calls needs a different sort:

```python
client = anthropic.Anthropic()

rows = client.beta.organization.analytics.usage.list(
    starting_at="2026-09-07T00:00:00Z",
    ending_at="2026-09-14T00:00:00Z",
    group_by=["actor"],
    order_by="requests",
    limit=25,
)

for rank, row in enumerate(rows, start=1):
    print(rank, row.group.actor, row.usage.requests)
```

Here `limit` controls page size, not the total number of rows iterated. In Claude's beta Usage and Cost Analytics API, `group_by=["actor"]` supplies the identities and `order_by="requests"` supplies the order.